Managed Agents supports web domain restrictions in Beta, for all models, on three platforms: the Claude API, Claude Platform on AWS, and Claude Models on Google Cloud (Anthropic managed). The restrictions are `allowed_domains` or `blocked_domains` lists on the `web_search` and `web_fetch` entries of the agent toolset, which set the sites a Claude agent's web tools can reach. Using them requires the beta header `managed-agents-2026-04-01`.